Hana, a platform administrator, keeps a GitHub personal access token in the `GH_TOKEN` environment variable on her workstation. When she runs `/install-github-app` in Claude Code and selects a repository at work, the wizard shows `Single sign-on authorization needed`. The organization enforces SAML single sign-on, and her token isn't yet approved for it.

Since she authenticates with a personal access token, the fix takes place on GitHub's website:

1. Open github.com/settings/tokens.
2. Select **Configure SSO** on the token that `GH_TOKEN` holds.
3. Authorize the organization that owns the repository.
4. Run `/install-github-app` again in Claude Code.

The last step matters because Claude Code checks access to the repository through the GitHub CLI before it starts setup, and that check is what GitHub refused the first time.